**Q: I've got a few skills set up in Claude now. If one job touches several of them, I figure I have to list each one in my prompt or only one will run. True?**

You don't have to list them. Claude skills, the packaged approaches you save for particular kinds of work, combine automatically when a task requires multiple areas of expertise. They coordinate without you specifying each one.

For example, if you have one skill holding your brand guidelines and another holding your analysis framework, a task that calls for both can draw on the two together. Describe the work you need done. As with any use of Skills, the Code execution and file creation setting has to be turned on.